`cache_creation_input_tokens` is the `usage` field where the cost of a Claude prompt cache pre-warm appears. A pre-warm is a request with `max_tokens: 0` that writes the cache ahead of real traffic. It bills zero output tokens, but the tokens written carry the normal cache-write charge. The spend happens now, and the return is a lower time to first token (TTFT) on the next real request.